**Do I still have to send `search-results-2025-06-09`? Our Claude API code has carried that header forever.**

Not on the Claude API or Vertex AI. That beta header enabled search result content blocks, the feature that gives RAG applications natural citations with source attribution. The blocks launched in beta on July 3, 2025, and during the beta you turned them on with `search-results-2025-06-09`. On August 8, 2025, they left beta on the Claude API and Vertex AI, and the header stopped being required there. Amazon Bedrock followed later: search result content blocks became available on it, with no beta header required, on November 21, 2025.